**How much reasoning is lost if I pull stored memory out of turn one?**

*Forty turns in, Claude API. I assume only the first reply or two depended on it.*

All of it is lost. Each `thinking` block is tied to the conversation before it, so taking a file or stored memory out of the opening message, or out of `system`, invalidates every earlier block. On 2026-12-16 this was observed to return a 400 on the Claude API with `prefix_mismatch_behavior` set to `"error"`. If you go ahead with the move, delete all earlier `thinking` and `redacted_thinking` blocks a single time, at a point between tool rounds, and record the strip. An unrecorded strip sends the refused blocks again on the following turn.